Two colleagues at a project-management software startup are comparing results. The emails that welcome new signups get opened by over half of recipients, while the emails sent to prospects get opened by about a quarter. The prospect owner worries that his emails are failing.

The benchmarks in the email-sequence skill of Anthropic's Marketing plugin suggest that both results are normal, because the two sequence types have different expected ranges. For onboarding sequences, the skill lists a 50-70% open rate, a 10-20% click-through rate, a 15-30% conversion rate and an unsubscribe rate under 0.5%. For lead nurture sequences, it lists 20-30% opens, 3-7% click-through, 2-5% conversion and, again, under 0.5% unsubscribes.

A quarter of prospects opening falls inside the lead nurture range. The skill also tells Claude to adjust these figures for industry and audience when the user supplies that context.